**Q: I put the wrong token URL in an OAuth vault credential's refresh settings. I can just update that field, right?**

No. On an `mcp_oauth` vault credential in Claude Managed Agents (beta, header `managed-agents-2026-04-01`), `refresh.token_endpoint` can't be changed after the credential is created, so the value has to be correct at creation.

The correct value is the token endpoint of the OAuth flow that issued your refresh token. Anthropic sends every refresh request to that URL when it renews an expired access token on your behalf. It's a separate field from `mcp_server_url`: a Slack credential, for example, pairs the server URL `https://mcp.slack.com/mcp` with the token endpoint `https://slack.com/api/oauth.v2.user.access`. Java and PHP name the field `refresh.tokenEndpoint`, while C# and Go use `Refresh.TokenEndpoint`.